**Architecture check: one service calls the Messages API through Google Cloud, another is built on Managed Agents. Can both use Claude's automatic retry on refusal?**

Only the first can, provided that it runs on Claude Models on Google Cloud (Anthropic managed) with a supported model. Server-side fallback, which reruns a refused request on another model within one call, is available only on the Messages API. Your Managed Agents service has to handle a refused turn another way.

Two platforms support the feature: the Claude API and Claude Models on Google Cloud (Anthropic managed). It is in beta on both, so each request needs the `server-side-fallback-2026-07-01` beta. On a platform outside those two, use client-side fallback, where the SDK does the retry.